Retention of model calls, not bug count, explains why one setup that scored higher on known bugs was passed over as the default in the claude-quickstarts pull request review crew. According to the crew's authors, calls to Fable are kept at least 30 days, so Balanced holds the default spot even though it fixed slightly fewer known bugs in their tests. The setup passed over is the plain Fable session, whose measured results were 55.0 of the 73 known bugs fixed, 110.0 other real faults fixed, and a cost of $1.39 a pull request.